**How many skills come with the AWS Serverless plugin, and what are they?**

Three. The AWS Serverless plugin on the Claude marketplace includes these specialized skills:

- **AWS Lambda** is the core skill, and it covers full-lifecycle serverless development.
- **AWS Serverless Deployment** handles infrastructure-as-code generation, SAM template validation, container-based local testing and production deployment workflows.
- **AWS Lambda Durable Functions** is for building resilient, long-running multi-step applications.

You don't have to choose among them by hand, because the plugin's skills activate automatically based on the context of what you ask Claude.